**Q: We're on a Team plan and MCP skills in Claude Code are off for us by default, so I figure there's nothing I need to do to keep it that way. Correct?**

That holds only until January 21, 2027. On that date, skills from MCP servers turn on by default for Team and Enterprise plans. To keep them off for servers other than claude.ai connectors, set `disableDirectMcpSkills` to `true` in managed settings before then:

```json
{
  "disableDirectMcpSkills": true
}
```

This key doesn't cover claude.ai connectors. An Owner controls their skills with the **Skills over MCP** switch in **Organization settings > Connectors**.